Full methodology, complete data tables, source documentation, technical details and extended analysis are kept out of a one-page executive briefing and placed in a separate appendix file. Claude is instructed to handle detailed information this way by the executive-briefing skill, which belongs to the research agent in Anthropic's GitHub repository anthropics/claude-agent-sdk-demos and transforms research findings into executive-ready briefings.